**Q: We want to switch off one of our organization's Claude plugins for a while, maybe bring it back next quarter. Do I just delete it?**

No. The Plugins API's Delete Plugin endpoint (`DELETE /v1/organizations/plugins/{plugin_id}`, Claude Enterprise only) is permanent and takes every version and the installation settings with it. To take an organization-owned Plugin out of use reversibly, set its organization-wide installation setting to `not_available`.

One more step is easy to miss. Group settings override the organization-wide setting for the members of those groups, so `not_available` alone does not cover them. Remove or change any group settings for that Plugin as well, and it is out of use in a way that you can undo later.